The developer of an airline's chat export utility expected the newest claude.ai conversations at the top of the first page. The oldest ones arrived instead, and it is unclear how to reach recent activity.

That order is by design in the Compliance API chat list, which serves Claude Enterprise organizations only. Results sort ascending by the `order_by` field, oldest first, and ties are broken by `id`. The default for `order_by` is `created_at`.

Each response carries three pagination fields: `first_id`, `last_id` and `has_more`. To move toward newer chats, the utility sends the previous response's `last_id` as `after_id`:

```bash
curl --fail-with-body -sS -G \
  "https://api.anthropic.com/v1/compliance/apps/chats" \
  -H "x-api-key: $ANTHROPIC_COMPLIANCE_ACCESS_KEY" \
  -H "anthropic-version: 2026-10-21" \
  --data-urlencode "after_id=$LAST_ID" \
  --data-urlencode "limit=100"
```

It repeats this while `has_more` is `true`. In an organization-wide walk the cursor is opaque and is passed back exactly as received.